**Attributing Claude requests to the operation that caused them**

To answer "which job triggered this Claude API call?" from a production trace, the SDK spans and the API's server-side spans have to land under that job. Both kinds of OpenTelemetry span are in beta, and the API's arrive only on the Claude API through a Console telemetry destination. The way to get this grouping is to wrap each unit of work in one span of your own, whether it is a cron run, a queue message, or a request handler, and call the Claude SDK within it.